**SDK thread helper: header, create and continue**

The SDK thread helper manages message threads, a beta feature of the Claude API's Messages API that keeps a conversation on the server for a short time. The helper attaches the `message-threads-2026-08-12` beta header to each request that uses the thread. Its first turn creates the thread. Every turn after that is a continue request, which carries just the new messages and omits `system` and `tools`, because the thread keeps the values from the create request.

The two `thread` values involved, first turn and then later turns:

```json
{"type": "create"}
```

```json
{"type": "continue", "previous_message_id": "<previous id>"}
```